**Full tool lineup in Anthropic's async loop example?**

*Quick one. Which tools does the Python example declare for the Claude Messages API, and in what order?*

There are three entries in its `tools` list:

1. `run_tests`, a slow custom tool that the loop runs in the background.
2. `list_packages`, a quick custom tool that the loop answers right away.
3. The wait tool, which comes last.

The third entry takes its limit from a constant defined above the list:

```python
MAX_WAIT_SECONDS = 600

{"type": "wait_20261101", "name": "wait", "max_wait_seconds": MAX_WAIT_SECONDS}
```

So the example's `max_wait_seconds` is 600. Both custom tools are stand-ins, and `run_tests` simply sleeps for 10 seconds before returning a fixed summary.